Sketching a homework-help service, a developer draws a box for "the place where Claude keeps condensed history" and plans a lookup call to fetch summaries later. Student sessions run long, so she wants the API to do the condensing.

Threshold compaction, in beta on the Claude Messages API, summarizes older turns on the server once input tokens reach a trigger. The flow is stateless, though: compaction results come back in the API response and are round-tripped from there. The summary arrives in a `compaction` block, and her application carries it into later requests, so the diagram needs a loop through her own code in place of the lookup box.

The feature is eligible for zero data retention, with restrictions applying to Covered Models. She enables it with the `compact-2026-01-12` beta header and a `compact_20260112` edit in `context_management.edits`.